Deterministic automation, AI tool orchestration, or a hybrid of the two: these are the three categories that Claude is told to choose among before it does any other planning for a Zoom MCP use case. The instruction to work out which one fits the goal is the first step of /setup-zoom-mcp, a skill in the Zoom plugin from Anthropic's knowledge-work-plugins repository.